**Questions and Answers on Charts, Growth Drivers and Citations in an Initiation Report**

These answers draw on the rules that the initiating-coverage skill (equity-research plugin, Anthropic's anthropics/financial-services repository) sets for Task 5, Report Assembly.

*Where do the report's charts come from?*
Task 4 delivers them as `[Company]_Charts_[Date].zip`. Step 1a tells Claude to extract that archive before going further, into a working directory such as `task4_charts/`, and then to check for 25-35 PNG files and for `chart_index.txt`.

*Can the charts be collected in one gallery?*
No. The first assembly principle wants them interspersed through the text rather than grouped, at an average of at least one per page and 25-35+ in all. Each page should carry text and visuals together, tables should interrupt long text blocks, and page coverage should land at 60-80%. The underlying view is that a good equity research report is text-dense with lots of illustrating images.

*How specific must the Growth Drivers section be?*
That section, which falls within Financial Analysis on pages 18-30, runs 800-1,200 words and covers 3-5 key drivers. Every driver needs a specific opportunity size, a timeline with milestones and supporting data from the model.

*Where do extended tables go?*
The appendices on pages 41-50 hold additional supporting tables: extended financial projections, detailed comparable companies data and sensitivity analyses. Detailed financial model assumptions are placed there too.

*How are sources cited?*
A data sources and references appendix lists all of them with dates, under five categories. SEC filings carry EDGAR links and earnings calls carry transcript links, followed by company materials, industry reports and news articles. Every URL must be a clickable hyperlink.